`rbac_role_permission_removed` is an activity type in the Claude Compliance API feed, which is read with `GET /v1/compliance/activities`. It records that a permission was removed from an RBAC (role-based access control) custom role. Four string fields describe the change: `role_id` identifies the role, `action` is the action that was permitted on the resource, `resource_id` identifies the resource, and `resource_type` is the type of resource the permission applied to. The activity is also recorded for a requested removal of a permission that the role already lacked.

```
GET /v1/compliance/activities?activity_types[]=rbac_role_permission_removed
```